A brewery's developer is about to link Claude to batch-fermentation tools that live on a private network. Her colleague looks at the plan, sees three containers, and asks which ones are the connection and which one is only there for testing.

In the quickstart for MCP tunnels on Claude Platform (research preview, access by request), the tunnel stack is two containers: the proxy, which is the `mcp-proxy` service, and `cloudflared`. The third container is a sample MCP server, a small tool server that runs alongside the stack so Claude has something to call.

Once all of it is running, Claude reaches the sample server at this address, with the tunnel's own domain filled in:

```
https://echo.<your-tunnel-domain>/mcp
```

The address works although nothing on the brewery's machine is listening on a public port.